"Compare the list with the tunnel's page" closes the certificate check in a Claude Enterprise MCP tunnel leak response, and the Owner follows the first case that applies, if any. Case one: a certificate or token that no cluster or host uses and no Owner recognizes. It is revoked unless the exception for an unrecorded certificate authority (CA) rules that out, and the compromised MCP tunnel response follows either way. Case two: your CA was revoked, so calls fail until it is replaced. New connect tokens are deployed first if a connect token leaked, then the engineer follows "If the CA was revoked".